A conversation stored by a multi-model harness should stay complete even when one model in the route, such as Claude Sonnet 5, cannot take part of it. Build that model's Claude API request separately: omit the unsupported messages and move whatever instructions and tools still apply into its top-level `system` and `tools`. When a supporting model takes a later turn, replay the whole stored history. This per-request omission applies to mid-conversation messages with `role: "system"`.